Marisol runs the website for a small ceramics studio and knows the product pages look wrong, but she cannot say in words how much padding or which shade she wants. She would rather move controls and watch the result.

The Playground plugin for Claude Code, in the GitHub repository anthropics/claude-plugins-official, builds playgrounds for this kind of problem. A playground is a self-contained HTML file with controls, a live preview, and a prompt that the user copies back into Claude. The plugin's playground skill includes several templates, and the one that fits Marisol is design-playground. It is meant for visual design decisions: components, layouts, spacing, color, typography, animation and responsive behavior. Her questions about padding and shade fall under spacing and color. Had she been building SQL queries instead, the skill's data-explorer template would be the matching one.